After a library catalogue's late-fee module was moved to new code, one comparison shows a total that differs from the old program's. The maintainer has ruled out her machine, nobody planned the change, and it is not a matter of an untested P0 business rule. She needs to know where the fix happens.

The `modernize-verify` command in the Code Modernization plugin for Claude Code does not patch the code itself: Claude never hand-edits built code, tests or outputs to improve a verdict. For any failing test or difference left once those three causes are excluded, the next step is:

```
/code-modernization:modernize-transform $system <module>
```

For a same-stack uplift, whose working copy is `modernized/$system-uplifted/`, it is:

```
/code-modernization:modernize-uplift $system
```

`$system` stands for the system's name, and `<module>` for the module concerned.